A communications manager at a community arts center is cutting the organization's AI policy down to half a page and looking for sentences to remove. One has to stay. Claude Academy's nonprofit tutorial says every version of an AI use policy, however short, needs a line requiring that a person check the output.

The example wording is: "A staff member reviews anything AI produces before it is sent externally, published, or used to make a decision about a person."

That sentence names three triggers. A funder email drafted with Claude is reviewed because it goes outside the organization, a newsletter article because it will be published, and a hiring summary because it feeds a decision about someone. The tutorial also suggests pointing staff to the AI Fluency for nonprofits course, which teaches how to check output well.